# Claude for Microsoft 365: One Conversation Across Four Apps

Claude for Microsoft 365 is Anthropic's set of four add-ins: Claude for Excel, Claude for PowerPoint, Claude for Word and Claude for Outlook. In the article "Collaborate with Claude across Excel, PowerPoint, Word and Outlook," Anthropic announced that the first three had become generally available and that the Outlook add-in had entered public beta for all paid plans.

The article starts from the observation that most work does not live in one application, so Claude moves between applications as the user does. Context carries over in three ways.

The first is between apps. Claude keeps the full context of the conversation as it moves from task to task. A person can triage an email in Outlook, open the attachment in Word to draft a memo in the team's template, build the supporting analysis in Excel, and turn that into a deck in PowerPoint, with no need to explain the work again at each step.

The second is between open files. When the spreadsheet, the deck and the memo are kept open side by side, changes flow among them. An adjusted assumption in Excel automatically updates both the chart in PowerPoint and the number in the Word memo.

The third is over time. Each file keeps its conversation, which means that closing the sidebar does not end the exchange. A user can reopen the sidebar the next day and pick up where they left off, using either the keyboard or voice.